**Q: I'm new to the Anthropic Python SDK. How can I find out how many tokens one of my pictures will use?**

Call `client.messages.count_tokens` with a user message that holds a base64 image block plus a text block, then read `.input_tokens` from the result. Here `MODEL` is the ID of the model you plan to use and `jpeg_bytes` is your JPEG file's content:

```python
import base64
import anthropic

client = anthropic.Anthropic()

tokens = client.messages.count_tokens(
    model=MODEL,
    messages=[{
        "role": "user",
        "content": [
            {
                "type": "image",
                "source": {
                    "type": "base64",
                    "media_type": "image/jpeg",
                    "data": base64.standard_b64encode(jpeg_bytes).decode(),
                },
            },
            {"type": "text", "text": "Describe the visible damage."},
        ],
    }],
).input_tokens
```

The Claude API returns the count without running inference. Run it on the original and on a downscaled copy to compare the two.